A game studio generates character dialogue with Claude through Anthropic's Bedrock client and an API key. Its upgrade checklist says to find out how the key header changes, yet a before-and-after comparison shows the same header.

The comparison is correct. The SDKs for Claude API version `2026-10-21` switch the main clients from `X-Api-Key` to `Authorization: Bearer <key>`, the form called a bearer token. These Bedrock clients already sent their API key that way in earlier releases:

- Python: `AnthropicBedrockMantle`
- TypeScript: `apiKey` in `@anthropic-ai/bedrock-sdk`
- C#: `ApiKey` in `MantleAwsClientOptions`
- Go: `APIKey` in `bedrock.MantleClientConfig`
- Java: `apiKey` on the `BedrockBackend` and `BedrockMantleBackend` builders
- PHP: `Anthropic\Bedrock\MantleClient`
- Ruby: `Anthropic::BedrockMantleClient`

For traffic from these clients, the studio can mark the key-header item as done and spend its effort on services that use the main client.